The "We Are / We Are Not" table is described as the core brand identity anchor in the guideline-generation skill of Tribe AI's Brand Voice plugin for Claude Cowork. Each row pairs an attribute with its counter. The skill's examples set "Confident" against "Arrogant" and "Approachable" against "Casual or sloppy". Claude is told to derive the attributes from the most consistent patterns across the brand materials, and each row should have supporting evidence.